The Zoom Video SDK UI Toolkit, Zoom's pre-built video chat interface, can be loaded into a web page from a CDN. The partner-built Zoom plugin for Claude shows a stylesheet link and a script tag, both under the path `uitoolkit/2.3.5` on source.zoom.us. After the script loads, the toolkit is accessed as `window.UIToolkit`.

```html
<link rel="stylesheet" href="https://source.zoom.us/uitoolkit/2.3.5/videosdk-zoom-ui-toolkit.css" />
<script src="https://source.zoom.us/uitoolkit/2.3.5/videosdk-zoom-ui-toolkit.min.umd.js"></script>
<script>
  const uitoolkit = window.UIToolkit;
</script>
```